Most mornings Giorgos Mehta, a product manager at a scheduling-software startup, flips between a Claude Cowork conversation and monday.com to check tasks, pull status and paste numbers into a planning doc. He would like the monday.com side to be present in the conversation so he stops switching.

The monday.com plugin for Claude Cowork is built for this. According to its listing, it brings a user's monday.com work into every Cowork conversation, and it names four things the user can do there: manage tasks, surface project status, collaborate on docs with live data, and build forms. Giorgos's morning routine maps onto three of those, since he handles tasks, checks status and edits a doc that depends on current figures. He does each by asking in natural language inside the Cowork conversation, with the plugin connected to monday.com through OAuth.